The `add_beta()` method takes a beta name, such as `"server-side-fallback-2026-07-01"`, and attaches the matching beta header to a Claude API request. It is called on the beta `MessageCreateParams` in the Rust SDK (the `anthropic` crate, beta). The call is the developer's responsibility, because setting a beta field on the params never adds the header automatically.

```rust
use anthropic::types::beta::messages::{BetaMessageParam, MessageCreateParams};

let params = MessageCreateParams::new("claude-opus-5-6", [BetaMessageParam::user("Hello")], 16000)
    .add_beta("server-side-fallback-2026-07-01");
```